**Comparing the agent's recommendation with the reviewer's verdict**

Finding the cases where a human disagreed with the agent requires both opinions on record. The Claude Cookbook fraud-review agent, which uses Claude Managed Agents and MongoDB Atlas, saves `recommended_decision` (from the agent) and `human_decision` (from the reviewer) side by side in the `event_data` of one audit entry. In the sample run, that entry for `txn-review-struct` carried `severity=warning`, and its decision record read `reviewed_by=human`. The entry's type is `escalated_to_human`, and Python can filter a list of the run's audit documents, `audits`, for overrides:

```python
overrides = [
    a
    for a in audits
    if a["event_type"] == "escalated_to_human"
    and a["event_data"].get("human_decision") != a["event_data"].get("recommended_decision")
]
```